**Spotting Microsoft 365 tool calls that never ran**

Two situations leave an approved call to the local Microsoft 365 connector with no tool executed, and Claude Desktop on 3P labels each in its audit telemetry. A user who is not signed in to the connector produces `user_disconnected`. A connector that the app could not start or reach produces `respawn_failed`. The remaining outcomes are `ok`, `error`, and `cancelled`. All five are values of the `status` attribute on the `builtin_m365_call` event that goes to the organization's OTLP collector.